The **Connect** button beside the **GitHub** heading on Claude's **Organization settings > Git providers** page starts the GitHub authorization used by Claude Tag. Once a GitHub account is connected, the button reads **Add organization**. After authorization, a table lists the GitHub accounts the Claude GitHub App is installed on. Its **Type** column reads **Organization** or **Personal**, and its **Status** column shows **Connected** for an account already linked to the Claude organization or **Not linked** for one that still needs linking.